**When Brand Voice builds guidelines from sales call transcripts, I gather its privacy rules cover the whole process and aren't just a final cleanup. True?**

That's correct. The guideline-generation skill in Tribe AI's Brand Voice plugin tells Claude to enforce its privacy constraints "throughout the entire generation workflow, not only at output time." There are three of them:

- Redact customer names and contact information from all examples.
- Anonymize company names in transcript excerpts, if that is requested.
- Flag any sensitive information detected during processing.

Of the three, only the anonymizing of company names depends on a request. Redacting customer names and contact details carries no such condition.